**Q: Any telemetry event for when a Claude Desktop user hits the token cap?**

Yes, `custom3p_token_limit_reached`. From Claude Desktop v20.12914.0 (2026-12-31), the app sent this event to your organization's collector when a user reached the limit set in the managed key `inferenceMaxTokensPerWindow`.

Two conditions apply: `otlpEndpoint` must be set, and `otlpDesktopLogLevel` must not be `off`. If users report reaching the cap and your collector shows nothing, check those two settings, then confirm that the users run v20.12914.0 or later.